Running Model Context Protocol (MCP) servers at scale called for server-side statefulness when a server had to ask the client for more input mid-request, which meant shared storage across instances or a stateful load balancer. A significant cut in that operating cost, for the common case, was the stated aim of a proposal created on 2026-02-03 that does away with both needs. Its name is Multi Round-Trip Requests, and its number is SEP-2322.